**How to upgrade a Claude Haiku 5.5 tagging bot that never used thinking**

Suppose a Messages API bot labels incoming product feedback with Claude Haiku 5.5, runs without thinking, and forces a tool call to record each label. These steps, taken from the longer checklist, prepare it for Claude Sonnet 5.6.

1. Change the model ID, then verify support on your platform, deployment, region, SDK, and any gateway.
2. Adopt adaptive thinking at `low` effort, because Claude Sonnet 5.6 can't turn thinking off. Raise the output limit, `max_tokens`, too. The model and effort fields look like this:

```json
{
  "model": "claude-sonnet-5-6",
  "output_config": {"effort": "low"}
}
```

3. Update the response code to handle thinking blocks. If a dashboard shows thinking text or the text between tool calls, set the thinking display.
4. Show progress and avoid timeouts if the bot streams thinking summaries, goes through LiteLLM, or has a client that waits for text.
5. Replace the forced tool call with `auto` and strict tools.
6. Clean the schemas of nonstandard keywords, and add a path for output that fails the schema. Both tasks apply to strict tools and to structured outputs.
7. Give a new name to any MCP server that the API rejects.
8. Keep batch requests within 128,000 output tokens.
9. If the bot uses an advisor that Claude Sonnet 5.6 rejects, replace it and expect encrypted advice.

Several of these steps touch tool definitions. When moving from Claude Haiku 5.5, apply any change to the system prompt or tools in new conversations.